**Can I forward Claude Tag's deal status straight to my VP?**

It reads directly from our CRM, so I figure it's always current.

**Answer:** Do one check first. Claude Tag, which is Claude answering as @Claude in your team's channel, builds a deal or account answer from the connected CRM record plus what the team has said in the channel. A record can be behind events: a call that took place yesterday may not have been logged yet. Look at the last activity in the CRM record before you pass the answer on. If the latest entry predates a call you know happened, the record-based part of the answer is missing that call. The answer says which parts came from the record, so you know what to verify.